Variations in Claude Design are alternative versions of a design that Claude produces on request. Claude Design is the feature for creating designs, interactive prototypes and one-pagers by chatting with Claude, available on the Free, Pro, Max, Ultra, Team and Enterprise plans. When you are unsure about a direction, ask Claude to show you 2–3 options. The reason for this recommendation is speed: comparing alternatives is much faster than guessing which direction is right.